# Troubleshooting `GET /v1/organizations/analytics/usage`

These entries cover the Claude API's beta Get Token Usage By Dimension endpoint, which requires an API key with the `read:analytics` scope or an Admin API key. An organization with HIPAA readiness enabled gets a 400 error on its requests to this endpoint.

**400 after adding `organization_ids[]`.** This filter limits a parent organization's report to up to 100 child organizations, given as UUIDs or `org_` IDs. Naming a child that has HIPAA readiness enabled returns 400; remove it, since the report omits such children anyway. The filter also requires an API key created at the parent organization level.

**No usage for a named organization.** An ID that is not one of the parent's children matches nothing. Running the report with `group_by[]=organization_id` breaks usage out per organization.

**400 after adding a `tags` filter.** Filters such as `tags[claude_project][cost_code][]=CC4410` (tags on the claude.ai Project where the usage ran) and `tags[claude_apps][cost_code][]=CC4410` (the value that `tags.claude_apps[cost_code]` shows in `group_by[]`) fail with 400 for a parent organization's API key, or where the organization can't use these tags.

**Tag values visible in logs.** A tag filter's keys and values travel in the URL, so they can appear in request logs.

**A bucketed request lacks an end.** Whenever `time_bucket_width` is `1d`, `1h` or `1m`, `ending_at` must be supplied.

**A per-minute range is too long.** With `1m`, keep the range within 24 hours, or within 6 hours if `group_by[]` includes `claude_project_id` or a tag.

**More pages than expected.** Bucketing yields a row for every bucket and dimension combination with usage, each bounded by its bucket's `starting_at` and `ending_at`, and the bucket counts toward `limit`.